`Error C2259: 'AuthServiceEventListener': cannot instantiate abstract class` is a build error covered by the Zoom plugin's checklist for the Zoom Meeting SDK for Windows. The compiler's note can name the missing member, for example `IAuthServiceEvent::onNotificationServiceStatus`, as abstract. The checklist says to implement all pure virtual methods: 6 in `IAuthServiceEvent` and 9 in `IMeetingServiceEvent`. Methods that sit inside `#if defined(WIN32)` blocks must be implemented too. The plugin is in Anthropic's knowledge-work-plugins repository.